`DELETE /v1/organizations/invites/{invite_id}` is the Admin API endpoint that withdraws an invite to a Claude Enterprise organization. It applies only while the invite is `pending`, meaning neither accepted nor expired. Withdrawal is also the first step in altering an invitation: to use a different email address or role, withdraw the pending invite and then create a new one with the right values.